**Doubling page sizes in the latency eval**

Thirty estimate lines instead of 15, 20 ledger rows instead of 10, and 40 catalogue numbers instead of 20 are the larger page sizes available in the Claude Cookbooks latency eval. Choosing them alters the descriptions of three tools too, and for that reason `tool_specs`, `first_turn` and `call_tool` all have to receive one consistent value. The `desk_agent` keyword that controls this is `big_pages`, which defaults to `False`:

```python
tool_specs(big_pages=True)
first_turn(item, big_pages=True)
call_tool(item, name, args, big_pages=True)
```